A ski-rental chain's booking assistant already uses US-only inference on the Messages API, and the developer is rebuilding it on Claude Managed Agents with the same location setting. The open question is whether the surcharge follows the assistant to its new home.

It does. In Claude Managed Agents the setting is the agent's `model.inference_geo`. When it is pinned to `"us"`, tokens consumed by sessions running that agent are billed at 1.1x the standard rates. This is the data residency multiplier, the same one that applies to US-only inference on the Messages API.

For Claude Opus 5.6, the $4 per million input tokens becomes $4.40 and the $20 per million output tokens becomes $22. The pin sits on the agent, so the estimate should cover all sessions that run it. On Amazon Bedrock, AWS bills sessions instead, and these rates don't apply.